An owner who walks a job site and records a two-minute voice memo on the way back to the office can have a branded proposal ready to edit on arrival. Claude sets the pricing from the business's past jobs, and the document is sent for signature after the owner gives approval. Photos, a request for proposal (RFP), or a pulled call transcript can also serve as the starting material. The workflow that does this in Anthropic's Claude for Small Business is `/proposal-builder`.